Where should a checklist live if Claude is going to review documents against it in Slack? Leave it as a readable document, stored in the tool connected to the channel or linked in the channel itself. Your `@Claude` request can then refer to it by name, such as "the review checklist". Claude Tag also has channel memory, but retyping or summarizing the checklist's items there is the approach to avoid.